**Claim check: "Claude Opus 5.5 teams finish research in half the time because helpers work in parallel"**

Verdict: the timing has support, but the explanation doesn't.

In Anthropic's measurements on the Claude API, a team was a Claude Opus 5.5 lead agent at `medium` effort that could start helper agents of the same model through a tool, with no cap on how many. On the typical task of DRACO, a deep-research benchmark, that team needed about half the time of a single agent. It also scored 3.3 points lower (95% interval 2.1 to 4.6 lower), which the claim omits.

Helpers can't account for much of the speed, because the Claude Opus 5.5 lead seldom started any. In the baseline team runs it did so in:

- 5 of 300 DRACO attempts,
- 13 of 1,479 attempts on Humanity's Last Exam,
- 0 of 280 attempts on an internal physics problem set.

The team numbers mostly describe the lead working alone under the team's own instructions and tools.

The same reading applies to a follow-up test, in which the team received a sentence saying that time matters and an elapsed-time clock such as `[elapsed 252s]` before each request. With those changes the team's typical DRACO task took 17% less time at 20% lower cost, and the score was 1.6 points lower (95% interval 0.3 to 2.8 lower).

Two limits apply to the timings. They are ratios between configurations because the harness's search, fetch and sandbox tools set part of the time, and other tools will be faster or slower. An Anthropic-internal safety check that customer requests don't have also added time per request. The unchanged team made about a third more requests on DRACO, so the check probably makes that saving look slightly larger.